**After upgrading Claude Code, a permission rule I've had for ages is suddenly flagged as invalid. What changed?**

Check whether the rule has text after its closing parenthesis, like this:

```
Bash(ls) x
```

Rules written that way never matched anything. Claude Code used to ignore them silently, and version 2.1.260 began reporting them as invalid settings.

Windows-style paths with parentheses are another source of settings errors. Take this rule:

```
Edit(C:\dir\(name)\**)
```

Here `\(` is read as an escaped parenthesis, not as a path separator followed by a parenthesis. Claude Code 2.1.260 improved the error for such rules so that it suggests an unambiguous spelling.